A print shop's automation has Claude Opus 5.5 click through layout software to queue jobs. It works at the branch that uses Amazon Bedrock, but the identical setup fails at the branch on Google Cloud.

Both branches declare the computer use tool as `computer_20251124`, and Claude Opus 5.5 treats that version differently by platform. Claude Sonnet 5.5 follows the same pattern:

| Platform | Claude Opus 5.5 and Claude Sonnet 5.5 |
|---|---|
| Claude API | only `computer_toolset_20260801` |
| Google Cloud | only `computer_toolset_20260801` |
| Amazon Bedrock | `computer_20251124` still accepted |

The Google Cloud branch switches to `computer_toolset_20260801`, which is generally available (GA) and needs no beta header. The Bedrock branch can keep `computer_20251124`, which is a beta tool. Going back to an older version is no fix for Claude Sonnet 5.5, which rejects `computer_20250124` on every platform.